An engineer at a logistics startup has three near-duplicate functions: one appends typed questions, one appends tool results, and one appends Claude's replies. He wants fewer moving parts in his Claude API project.

With the Anthropic Python SDK, two helpers can cover every case by checking for the `Message` type, which is the full response object:

```python
from anthropic.types import Message

def add_user_message(messages, message):
    user_message = {
        "role": "user",
        "content": message.content if isinstance(message, Message) else message
    }
    messages.append(user_message)

def add_assistant_message(messages, message):
    assistant_message = {
        "role": "assistant",
        "content": message.content if isinstance(message, Message) else message
    }
    messages.append(assistant_message)
```

When given a `Message`, each helper stores its `content` blocks. Anything else, whether a string or a list of blocks, is stored as is. The two functions differ only in the `"role"` value.